**What rules should I give Claude Fable 5 for keeping its notes tidy?**

*I gave my agent a place to save lessons between runs. What should the prompt say so the notes stay useful?*

Cover the format, what to save, and upkeep. This prompt is recommended for Claude Fable 5:

```text
Store one lesson per file with a one-line summary at the top. Record corrections and confirmed approaches alike, including why they mattered. Don't save what the repo or chat history already records; update an existing note rather than creating a duplicate; delete notes that turn out to be wrong.
```

Successes count as lessons here just as corrections do, and each note carries the reason it mattered. The last three clauses handle maintenance: leave out anything already captured elsewhere, revise a note when one exists on the topic, and remove notes later found to be mistaken.